Settings placed in `HKCU`, written to a user's own configuration file, or received from an admin console organization reached through a user's own sign-in won't let an OpenSSH client such as the one in Git for Windows connect Claude Desktop to SSH remote session hosts. For any client that isn't Microsoft's, the Windows app accepts the two required values, `sshTransport` and `sshClientPath`, only when each one arrives from machine policy or from the bootstrap server named in machine policy.